At a furniture retailer, a developer runs an agent that checks product listings. It keeps opening extra tabs, and her cleanup script closes the strays after every run. She would rather the agent were never offered tab opening at all.

Her agent uses the browser toolset, `browser_toolset_20260801`, in the Claude API's beta Messages endpoint (POST `/v1/messages`). This nameless `tools[]` entry declares a family of browser actions called members, and its optional `configs` object takes overrides keyed by member name. A member disabled through `configs` is removed from the schema served to the model.

Five navigation and tab members that accept overrides are `navigate`, `new_tab`, `list_tabs`, `switch_tab` and `close_tab`. The key she needs is `new_tab`, typed as `BetaBrowserNewTabConfig` or null. Because overrides are sparse, she can omit `navigate`, `list_tabs`, `switch_tab` and `close_tab`, and their defaults apply.